A fresh .NET project for a school's quiz generator refuses to compile. The teacher who maintains it wrote a loop that shows Claude's questions live and gathers the finished reply, but the top of the file has a single `using` line and type names are unresolved.

Streaming code in the Claude API C# SDK that collects events with `MessageContentAggregator`, the helper that builds the final `Message`, is written with three namespaces imported: `Anthropic`, `Anthropic.Helpers` and `Anthropic.Models.Messages`.

```csharp
using Anthropic;
using Anthropic.Helpers;
using Anthropic.Models.Messages;

var aggregator = new MessageContentAggregator();
await foreach (RawMessageStreamEvent streamEvent in client.Messages.CreateStreaming(parameters).CollectAsync(aggregator))
{
    // display quiz text as it arrives
}
Message message = aggregator.Message();
```

In this snippet `client` is the project's SDK client and `parameters` is a `MessageCreateParams`. The aggregator shown is for `client.Messages`; a stream from `client.Beta.Messages` is collected with `BetaMessageContentAggregator`.